A systems administrator at a university, Fatima, is building a monthly usage snapshot of Zoom. It should show how busy the room-connector ports are, which app versions people run and how much chat takes place, and she must pick a permission for each call.

She consults the granular scopes reference in the partner-built Zoom plugin in Anthropic's knowledge-work-plugins repository, which pairs Zoom API endpoints with OAuth permission strings known as granular scopes. Get CRC port usage, where CRC stands for Conference Room Connector, uses `dashboard:read:crc_port_usage`. List the client versions uses `dashboard:read:client_versions`, and Get chat metrics uses `dashboard:read:chat`. Each is listed with the `:admin` or `:master` suffix.

Using the admin variants, her list reads:

```
dashboard:read:crc_port_usage:admin
dashboard:read:client_versions:admin
dashboard:read:chat:admin
```

The port usage scope begins with `dashboard:`, since the endpoint sits in the Dashboards table.